An HR manager at a support center keeps losing agents after a few months, and exit interviews mention answering the same simple questions all day. She asks whether any company has tied its automation plans to keeping staff longer.

Humach, a customer experience solutions provider that uses Claude in Amazon Bedrock, stated that aim. According to the Claude customer case study on Humach, the company wanted to enable its human agents to handle more complex customer interactions. Humach expected this to lead to higher job satisfaction, longer agent tenure and a better customer experience. The other half of the plan was letting customers resolve repetitive requests themselves. The case study says that in a time of global service shortages, effective customer self-service was key to preventing undesirable call experiences and customer dissatisfaction. Longer tenure appears there as an aim, without a measured figure.